**Q: In the Zoom plugin's Linux Video SDK bot example, raw audio gets subscribed whether or not audio actually started, right?**

No. The subscription happens only after audio starts successfully. In the session-join example from the Zoom plugin in anthropics/knowledge-work-plugins, `BotDelegate::onSessionJoin()` gets an `IZoomVideoSDKAudioHelper*` from `video_sdk_obj->getAudioHelper()`, where `video_sdk_obj` is the SDK object, and calls `startAudio()`. If the result is `ZoomVideoSDKErrors_Success`, it calls `audio->subscribe()`, an optional step that subscribes to raw audio. Any other result skips the subscription and prints the error code.

```cpp
IZoomVideoSDKAudioHelper* audio = video_sdk_obj->getAudioHelper();
if (audio) {
    ZoomVideoSDKErrors err = audio->startAudio();
    if (err == ZoomVideoSDKErrors_Success) {
        printf("  Audio started\n");

        // Subscribe to raw audio (optional)
        audio->subscribe();
    } else {
        printf("  Failed to start audio: %d\n", err);
    }
}
```